**Q: How many BAAs does HIPAA readiness take when the Claude deployment in Microsoft Foundry is hosted on Azure?**

Two. A deployment hosted on Azure needs a Business Associate Agreement (BAA) with Anthropic and a separate BAA with Microsoft. One more item is required besides the agreements: the HIPAA configuration has to be enabled on the Azure subscription, which you request through your Anthropic account team. With all three in place, Claude in Microsoft Foundry is an eligible service for HIPAA readiness, the arrangement for organizations that handle protected health information (PHI).

Meeting these requirements doesn't bring Claude Code into scope. HIPAA readiness doesn't cover Claude Code through Foundry, so PHI has to stay out of those sessions. Other exclusions exist as well, and you should review them before sending PHI.